`--beta` is needed on some `ant` CLI commands for customer-owned storage and not on others. External Storage requests, which act on Anthropic's record of your bucket, get `anthropic-beta: efs-2026-10-01` from the CLI unprompted. Workspace requests that set `inference_data_privacy` don't, so commands that attach or detach a Google Cloud Storage bucket take this option:

```bash
--beta efs-2026-10-01
```

The value is the beta identifier for Enterprise Frontier Safeguards (EFS), a Claude Platform beta whose customer-owned storage keeps Sealed Safety Data in your own cloud account.